**Q: A colleague told me Read AI's Claude integration has a whole set of tools just for folders, more than just listing them. True?**

Your colleague is right. Read AI is an AI meeting notetaker listed in the Claude marketplace, and nine of the 15 tools in its listing are folder tools. Three have names about getting or listing: `get_folder`, `list_folders` and `list_folder_items`. Four are named for actions on a folder itself: `create_folder`, `update_folder`, `delete_folder` and `share_folder`. The last two, `add_folder_items` and `remove_folder_items`, are named for changing a folder's items. The listing provides these names without further detail on how each tool works.